Going through existing Message Batches from Java, for example to see their IDs and states, takes two chained calls in the Claude Java SDK. Message Batches are groups of Claude Messages API requests that run asynchronously. The first call, `list()` on `client.messages().batches()`, asks for the batches. The second, `.autoPager()`, is applied to that result and lets the code iterate over them.

```java
client.messages().batches().list().autoPager()
    .forEach(b -> System.out.println(b.id() + " " + b.processingStatus()));
```